**We don't aggregate transactions in TRES Finance at all. My guess is the Rollup Breakdown report won't tell us anything new. Is that so?**

Your guess is correct. Rollup Breakdown (`ROLLUP_BREAKDOWN`) lists the individual transactions behind a rollup entry, and it matters only when an organization uses rollup rules, which are aggregation rules. The tres-report-advisor skill in the TRES Finance plugin for Claude Code says that for an organization that does not aggregate transactions, the report will either be empty or be identical to the Transaction Ledger. In your setup, Transaction Ledger (`BASIC_RAW_TRANSACTIONS`) already gives you the same information.